**Pitching legal summarization with Claude to my team tomorrow. What's the short case for it, and is there something concrete I can show them?**

Claude can summarize legal documents efficiently, extract key information from them and expedite legal research. Teams can use it to streamline three kinds of work: reviewing contracts, preparing for litigation and handling regulatory matters. The benefits to mention are saved time and accuracy in your legal processes. For something concrete, open the summarization recipe in the Claude Cookbook, which shows an example legal summarization implementation built with Claude. It's at https://platform.claude.com/cookbook/capabilities-summarization-guide.